**Registration and execution: two separate acts in Claude Managed Agents**

A session in Claude Managed Agents (beta, header `managed-agents-2026-04-01`) pairs an agent with an environment and keeps conversation history across interactions. It behaves as a state machine: its job is to track progress. Execution comes from events, which are inputs such as a `user.message` sent to the session.

This division explains what a plain create request does. When the request has no `initial_events`, the session is registered and no work begins. The agent has not been handed a task, so it has nothing to act on.

One thing does start right away. The environment's sandbox begins provisioning at the moment of creation, with or without `initial_events`. As a result, the agent's first tool call does not wait on the sandbox.

A task reaches the session in one of two ways. The first is a user event sent after creation. In the Python SDK:

```python
session = client.beta.sessions.create(
    agent=agent.id,
    environment_id=environment.id,
)

client.beta.sessions.events.send(
    session.id,
    events=[
        {
            "type": "user.message",
            "content": [
                {"type": "text", "text": "List the files in the working directory."}
            ],
        },
    ],
)
```

The session ID is the first argument to `send`, and `events` is a list. Here it holds a single `user.message` whose `content` is a list with one text block.

The second way is to place the first event in the create request through `initial_events` (`initialEvents` in Java and PHP, `InitialEvents` in C# and Go). A non-empty list starts the agent loop in that same call, and the session is created directly in the `running` status.

On Amazon Bedrock, most samples of this kind need changes before they run.